A team that wants agents to modernize its codebase needs a dynamic workflow customized for that job, and it develops one with Claude Code. The recommended way to begin is with the code modernization plugin. That advice comes from Anthropic's forward deployed engineers, whose September 2026 article on preparing for AI-driven code modernization divides the project into six steps and names the fifth one "Build and refine the agentic workflow."